`instructions`, the standing guidance that Claude reads in every Claude Tag session, has a list as its entry in `sources`, the field that names where each setting comes from. The list includes each level that supplies text, ordered from broadest to nearest, and it has no items if no level supplies any. When the read returns stored values, the only level that can appear is the channel or workspace being read. This applies to the Claude Tag API, a beta for Claude Enterprise organizations only.